**Q: We tweaked our grading rubric last month, and I suspect this month's scores can't be lined up against the older ones. Am I overthinking it?**

You're right to suspect that. The audit checklist in the eval-audit-and-sweep skill, from Anthropic's "Picking the Right Model" workshop in the cwc-workshops repository, states that scores from before and after a grader change are not comparable. It therefore asks that the grader prompt, the rubric and any normalisation code (code that tidies answers before they are compared) be versioned alongside the task set. If your eval reports trends over time, the checklist says each data point should record which grader version produced it, so a reader can see where a grader change sits in the series.